**I've shipped healthcare software for years, and I assume that when an abstractor at Carta Healthcare flags a bad extraction, the fix waits for a later release. Right?**

Not according to Anthropic's "How startups build with Claude" article of April 8, 2026. It reports that Carta Healthcare takes the abstractor's explanation of the problem, turns it into a revised prompt for Lighthouse, its Claude-powered clinical data abstraction platform, and ships that prompt the same day. The article credits the turnaround to the company's early priority on context engineering, the work of deciding what information the model is given, what is left out, and in what order. Abstractors are the trained staff who read patient charts and produce registry-ready data.